Workflows, team dynamics, skill development and even the measurement of engineering success all need thoughtfully orchestrated change if agentic coding is to succeed in an organization, and picking the right tool is only part of the job. Anthropic reached that view through its work with engineering teams of various company sizes and in various industries. The argument is made in Anthropic's guide on scaling agentic coding across an organization, on claude.com.